**Q: Can I skip a filing or two when I upload documents to Claude for biotech due diligence? Surely it'll be obvious if something important is missing.**

Don't count on that, because a missing filing doesn't announce itself. Leave out the clinical trial protocol and the trial-design analysis in Claude's research memo has nothing behind it. Leave out the 10-Q, the quarterly SEC filing, and nothing can contradict the guidance in the 10-K, the annual one. Findings that depend on comparing documents surface only when those documents are in Claude's context at the same time. Attach the complete set of 10-K, 10-Q, proxy, trial protocol and patent filings in one message before sending your prompt.